**Reading the morning-note Template Section by Section**

The morning-note skill in Anthropic's anthropics/financial-services repository gives Claude a fill-in template for an analyst's morning meeting note. The finished note should be readable in 2 minutes. The template reads:

```
**[Date] Morning Note — [Analyst Name]**
**[Sector Coverage]**

**Top Call: [Headline — the one thing PMs need to hear]**
- 2-3 sentences on the key development and why it matters
- Stock impact: price target, rating reiteration/change

**Overnight/Pre-Market Developments**
- [Company A]: One-line summary of earnings/news + our take
- [Company B]: One-line summary + our take
- [Sector/Macro]: Relevant sector-wide development

**Key Events Today**
- [Time]: [Company] earnings call
- [Time]: Economic data release (expectations vs. our view)
- [Time]: Conference or investor day

**Trade Ideas** (if any)
- [Long/Short] [Company]: 1-2 sentence thesis + catalyst
- Risk: What would make this wrong
```

After the two header lines comes the Top Call. Its headline carries the single message that portfolio managers (PMs) need, and a short explanation and the effect on the price target or rating sit beneath it.

Overnight/Pre-Market Developments allots each company one line, and that line pairs the earnings or news with "our take". A relevant sector-wide or macro development gets its own entry.

Key Events Today is ordered around times. Earnings calls, conferences and investor days are listed, and each economic data release is shown with expectations set against the analyst's view.

Trade Ideas is the only optional section. Each idea states its direction, long or short, names the company, gives a thesis and catalyst in 1-2 sentences, and adds a risk line on what would make it wrong. The repository says such drafts are staged for human sign-off and are not investment recommendations.